**Is Claude Academy meant to be a finished product, or does Anthropic have more planned for it?**

Anthropic does not describe it as finished. In its August 20, 2026 post "Anthropic's approach to teaching and learning AI," the company said it believes Claude "can be a tremendous learning partner" and that it has big plans to fully realize that vision inside Claude Academy, its set of courses, tutorials, and use cases for learning to use AI. The same sentence carried a caveat: "there's still a lot of work ahead of us." So the learning-partner role was a stated belief and goal as of that date, and Anthropic acknowledged that it had not yet been fully realized in Claude Academy.